Ahead of a budget review, a university facilities director remembers that his staff built several overview displays for their maintenance projects, but he cannot recall which exist or what the one for summer repairs shows. These are Smartsheet dashboards, and the Smartsheet connector for Claude reaches them with two tools. The first, `list_dashboards`, lists the dashboards. The second, `get_dashboard`, retrieves one of them. He can ask Claude in conversation which dashboards there are and then ask for the summer repairs one. Those two are the only dashboard tools named in the connector's Claude marketplace listing; its other tools concern search, workspaces, folders, sheets, rows, columns, cells, comments and discussions.